**Can one team keep seeing list prices while everyone else gets the gateway's contracted rates? And can another team have its own numbers?**

Both are set per managed policy. A Claude apps gateway on Claude Code v2.1.268 or later normally adds its `pricing` rates to each policy as the `modelPricing` managed setting.

To opt one policy out, set `modelPricing` to `{}` in that policy's `cli` block in `gateway.yaml`. Developers matched by that policy stay at list price.

To give a policy its own rates, set `modelPricing` in its `cli` block with its own `multiplier` or `overrides`. The policy keeps that `modelPricing` whole, and the gateway adds no rates of its own to it, so nothing from the `pricing` block is merged in.